MCP tool search and Claude Code's experimental beta features are on by default in Claude Desktop on 3P when a custom base URL is at the provider's own host. For Amazon Bedrock and Amazon Bedrock Mantle, that means Amazon's host, including a VPC endpoint. For Google Cloud's Agent Platform, it means Google's host, including a Private Service Connect name. Before Claude Desktop 19.56994.0, both tool search and the beta features are off by default with these URLs.